A visiting nurse named Tobias asks Claude for Android whether he is free on Friday afternoon. He expects the phone to ask whether Claude may look at his schedule, but nothing pops up.

Reading a calendar is one of the Android app features that needs permission, and Claude for Android normally asks with a prompt offering Allow once, Always allow, or Don't allow. When that permission prompt doesn't appear, Tobias has three checks to make. He confirms that the app Claude needs permissions for, here his calendar app, is installed and set up on the phone. He then opens Settings > Apps > Claude and verifies that Claude for Android has the required permissions. Finally, he makes sure that the Android operating system itself is up to date.